**How to route jobs to an effort level on Claude Sonnet 4.6 and Claude Sonnet 5**

An application that handles several kinds of job can keep its effort choices in one lookup table. Effort controls how many tokens Claude spends, and the Messages API takes it as `output_config.effort`. This Python example covers two models.

```python
client = anthropic.Anthropic()

EFFORT = {
    "claude-sonnet-4-6": {"chat": "low", "coding": "medium", "reasoning": "high"},
    "claude-sonnet-5": {"chat": "low", "coding": "high", "hardest_coding": "xhigh"},
}

def ask(model, job, prompt):
    return client.messages.create(
        model=model,
        max_tokens=4096,
        messages=[{"role": "user", "content": prompt}],
        output_config={"effort": EFFORT[model][job]},
    )
```

1. **Always pass a value.** Both models default to `high` (Claude Sonnet 5 does so on the Claude API and in Claude Code). On Claude Sonnet 4.6 the recommendation is `medium`, and leaving effort unset can bring unexpected latency.
2. **Fill in Claude Sonnet 4.6.** `medium` balances speed, cost and performance best and suits agentic coding, tool-heavy workflows and code generation. `low` serves high-volume or latency-sensitive chat and non-coding traffic. `high` is for complex reasoning where quality outranks speed or cost.
3. **Fill in Claude Sonnet 5.** `high` handles complex reasoning, coding and agentic tasks where quality matters most, and `xhigh` takes the hardest coding and agentic tasks. `low` again serves high-volume or latency-sensitive chat and non-coding work.
4. **Add a budget row if needed.** Claude Sonnet 5 at `medium` is comparable to Claude Sonnet 4.6 at `high`, so it is the cost-saving step down from the default.
5. **Add `max` deliberately.** On either model it is for tasks that need the highest capability with no constraint on token spending.